**Got a `ValidationException` mentioning the retention mode on my test call to a Claude model in Bedrock. Now what?**

Set the account's earlier retention mode again, then contact your Anthropic account team. That is the prescribed response when the error appears during setup of zero data retention (ZDR) for end customers on Amazon Bedrock.

The test call matters for models that the `allowed_modes` check on `bedrock-mantle` couldn't find, which Amazon Bedrock might offer only on `bedrock-runtime`. After the mode is `none`, each of those models gets a test request. When Amazon Bedrock answers, the account can use that model with ZDR. The rollback depends on having noted the previous mode before the change, which this command shows on `bedrock-runtime`:

```bash
aws bedrock get-account-data-retention --region us-east-1
```